On day one of building a subtitle translation service, a developer at a film post-production house creates the app that studios will connect their organizations to. He sends the link to a friendly studio, assuming his company's invoiced account means anyone can connect right away. The studio is turned away.

Invoiced billing, where Anthropic invoices an organization for API usage instead of selling it prepaid credits, doesn't exempt a Linked billing app from testing. Linked billing is part of Claude Platform OAuth, in beta. The new app starts with **Who can link** set to **Test users only**, so he must add the studio contact to the app's **Test users** list; anyone else is refused, and the app receives `access_denied` if they return to it. Each tester must also set a monthly spend cap of $50 USD or less, and testing uses real money.